Members of a gym chain ask an in-app helper about their membership agreements. All chats share one set of instructions, and each chat then grows in its own direction. The developer wants both parts reused without tracking message positions.

The Claude Messages API allows both prompt caching methods in one request. An explicit breakpoint, `cache_control` on the system block, caches the system prompt. Automatic caching, the top-level `cache_control`, follows the conversation by targeting its last cacheable block:

```json
{
  "model": "claude-opus-5-6",
  "max_tokens": 1024,
  "cache_control": { "type": "ephemeral" },
  "system": [
    {
      "type": "text",
      "text": "You are a helpful assistant.",
      "cache_control": { "type": "ephemeral" }
    }
  ],
  "messages": [{ "role": "user", "content": "What are the key terms?" }]
}
```

Here `system` is an array of blocks so that it can carry the marker. The automatic breakpoint uses one of the 4 available slots. Amazon Bedrock (`bedrock-runtime`) rejects the top-level field with a 400 error.